**Q: What signs of success should I expect after hooking a customer-managed key up to a Claude workspace?**

Look for two signals, one in Claude and one at your cloud provider. After you attach a customer-managed encryption key (CMEK) to a Claude Platform workspace and click **Confirm**, the Claude Console displays **Workspace settings updated.** Then, once the key takes effect, Anthropic's calls to the key show up in your cloud provider's audit log.

For an AWS KMS key, be aware that each check of the key in Claude adds four expected access-denied errors to CloudTrail, and you can filter those out. The attachment itself is permanent and can't be removed or replaced.